An architecture firm's document assistant uploads building specifications once and refers to them in later questions to Claude. Its HTTP wrapper attaches an old beta header to every call. A developer writing a new file-browser screen notices that the wrapper's list responses are in an older format than he expected.

The uploads go through the Files API, which left beta on the Claude API on August 19, 2026. The `files-api-2025-04-14` beta header is no longer required on requests to the `/v1/files` endpoints, or on Messages API requests that reference an uploaded file.

The header still has an effect, which explains the mismatch. A `/v1/files` request that sends it keeps working but returns the previous response format, while a request without it gets the current one. He should remove the header from the wrapper and update any code that parses file responses in the same change.